**Keeping a CI job alive through capacity errors in Claude Code**

An unattended Claude Code run, a CI job for instance, normally gives up on `429` and `529` capacity errors once it has used the attempts allowed by `CLAUDE_CODE_MAX_RETRIES`. To continue retrying beyond that count, turn on the retry watchdog, which is off until you set it:

```bash
export CLAUDE_CODE_RETRY_WATCHDOG=1
```

The watchdog doesn't retry everything. For requests outside fast mode, a `429` for a usage-credit spend limit is one response that ends the retries, on v2.1.239 or later.